**Comparison: `setManualFiatValue` and `setBatchManualFiatValue` in TRES Finance**

The `tres-asc845-swap-reprice-skill`, part of the TRES Finance plugin for Claude Code, changes the fiat values of a swap's inflow subtransactions so that a clearing account nets to zero. It names two GraphQL mutations for writing those values, and they differ in what they accept and when they fit.

| | `setManualFiatValue` | `setBatchManualFiatValue` |
|---|---|---|
| Target | One subtransaction, by `id` | Several, by `ids` (a list) |
| Value argument | `newFiatValue` | `newUnitValue` |
| Value type | String | Float |
| Value applied | The fiat value passed in | `newUnitValue * amount` |
| Place in the skill | The instructed route, run one at a time | An option if speed is preferred |

The single mutation has this shape:

```graphql
mutation SetManualFiatValue($id: ID!, $newFiatValue: String!, $currency: String) {
  setManualFiatValue(id: $id, newFiatValue: $newFiatValue, currency: $currency) {
    subTransaction {
      id
      fiatValue
      isManualFiatValue
    }
  }
}
```

Both `$id` and `$newFiatValue` are required, while `$currency` is declared as a plain `String`. The new value must be sent as a string, and the response carries the subtransaction's `id`, `fiatValue` and `isManualFiatValue`.

The skill tells Claude to execute this mutation one subtransaction at a time, not as a batch, so that locked-period errors can be handled gracefully.

The batch mutation works from a price per unit and multiplies it by each subtransaction's amount. For that reason it should be used only if every subtransaction in the batch should have the same unit price. Where it is chosen for speed, the skill says to group the inflows by asset where a uniform per-unit price applies.